Priya has just joined an infrastructure team and wants a list of the machines her company monitors in Datadog, plus a count of how many are up. The Datadog REST API endpoint reference in the `datadog-api` skill, part of the datadog plugin in Anthropic's claude-tag-plugins repository, lists a separate call for each need.

`GET /api/v1/hosts` lists hosts. Its parameters are `filter`, `sort_field`, `sort_dir`, `start`, `count`, `from` and `include_muted_hosts_data`. For numbers alone, `GET /api/v1/hosts/totals` returns active and up counts, so she does not have to fetch the list and count it herself.

Both requests go to `${DD_API}`, such as `https://api.datadoghq.com` for the US1 site, with the API key and application key headers:

```
GET ${DD_API}/api/v1/hosts/totals
DD-API-KEY: ${DD_API_KEY}
DD-APPLICATION-KEY: ${DD_APP_KEY}
```